**I wrote a test for thinking block prefix errors on the Claude API and it passed first try. Am I done?**

Not until you've watched it fail. The prefix check rejects a thinking block when content before it has changed, and your test must show it can detect that. Run a session through your own code with prompts that make Claude think, then deliberately change something earlier in the request.

For this step, send the beta header `anthropic-beta: thinking-binding-controls-2026-08-01` and this setting:

```json
{
  "thinking": {
    "type": "adaptive",
    "block_binding": {
      "prefix_mismatch_behavior": "drop_block"
    }
  }
}
```

With `"drop_block"`, the response's `input_transformations` array lists every invalid block, where an error would stop at the first one. Once the deliberate change shows up there, take it out and move on to your real sessions.